When an integration built on the Compliance API needs to read a flagged message, a key is not the credential to send. That holds for a Compliance Access Key (`sk-ant-api01-...`) and for a Console Admin API key (`sk-ant-admin01-...`) alike. The credential meant for reading a flagged message is an access token.